**Inspecting tool results inside the runner loop**

To see what the tools returned for Claude's latest assistant message while iterating over the Anthropic TypeScript SDK's beta tool runner, ask the runner for the tool response. One exists only when that message has tools to execute. You may supply an `AbortSignal`, which reaches each tool's `run` method; the default is the signal in the request options. The call is `BetaToolRunner.generateToolResponse(signal?)`.

```ts
const controller = new AbortController();
const toolResponse = await runner.generateToolResponse(controller.signal);
if (toolResponse) {
  console.log(toolResponse.content);
}
```